The ChEMBL connector for Claude works, on the provider side, by querying ChEMBL's RESTful API and SQL database. These hold standardized, manually curated data extracted from three kinds of origin: medicinal chemistry literature, clinical trials databases, and high-throughput screening campaigns. All of the bioactivity data includes confidence scores, data validity flags, and full provenance that traces back to the original publications.